Claude Code offers eight settings for large codebases:

- per-directory CLAUDE.md files
- `claudeMdExcludes`
- `Read` deny rules in `permissions.deny`
- code intelligence plugins
- `worktree.sparsePaths`
- `--add-dir` or `additionalDirectories`
- per-directory skills
- plugins in an internal marketplace

Each one is independent of the others. They layer rather than replace each other, so a team applies whichever of them fit its repository and can combine them.